Web search and web fetch are separate tools in the Claude Managed Agents (beta) agent toolset, so disabling the web takes two entries, not one. The guidance is to have them on only when the job needs the web. In the C# SDK, search is controlled by `BetaManagedAgentsWebSearchToolConfigParams` and fetch by `BetaManagedAgentsWebFetchToolConfigParams`, both placed in the toolset's `Configs` list.

```csharp
var noWebToolset = new BetaManagedAgentsAgentToolset20260401Params
{
    Configs =
    [
        new BetaManagedAgentsWebSearchToolConfigParams { Enabled = false },
        new BetaManagedAgentsWebFetchToolConfigParams { Enabled = false },
    ],
};
```